Which rate should a benchmark use when a price has dropped since launch? For its September 24, 2026, runs, Anthropic took each run's recorded token counts and applied today's figure of $0.10 USD per million cached tokens read. The launch figure, $0.20 USD per million, was not used. Both amounts are cache-read prices for Claude Sonnet 5.5 on Claude Platform, and other Claude models have their own cache-read prices.